Capitalizing a fixed asset with a full depreciation schedule is possible from a Claude conversation, and seven tools relate to that work. Depreciation books are served by `list_depreciation_books` and `get_depreciation_book`. The fixed-asset tools are `create_fixed_asset`, `patch_fixed_asset`, `delete_fixed_asset`, `preview_fixed_asset_schedule` and `get_fixed_asset_schedule`. They appear in the tool list of DualEntry, the accounting plugin on the Claude marketplace, whose listing describes this capitalization capability.